An agent handed a stack of scans and asked for a typeset summary has tools for each stage in a `cloud` environment of Claude Managed Agents (beta). Recognizing characters in images is the job of `tesseract`, which ships with English language data. Producing the typeset result falls to TeX Live through `latexmk`, `xelatex` or `pdflatex`. Working on the PDF files themselves is covered by `qpdf` and by Poppler's `pdftoppm` and `pdftotext`, all pre-installed in the Anthropic-managed sandbox.